On Monday a developer finds that the database helper configured in her project no longer connects in Claude Code, and a plugin's tool that runs on her own machine has also gone quiet. The week before, an administrator of her company's Claude Desktop on 3P (third-party) deployment had added a list of approved plugin addresses.

That list is `allowedPluginMcpServers` (since version 2.2553.0), and both symptoms follow from it. Once the key is set, no entry allows a plugin's local (`stdio`) MCP server, and Claude Code connects no server that a user or project configures. Entries are URL patterns for remote servers only, so adding one cannot bring a plugin's local server back.

Administrators should also review hooks before setting the key: actions that a hook checks through any of these stopped servers go ahead by default. Claude Code managed settings usually win without `parentSettingsBehavior: merge`.